`AnthropicFullAccess` is the one managed policy on Claude Platform on AWS that includes the IAM actions for the Safety Cases API, the API for reviewing messages flagged by automated safety monitoring. Those actions are `RevealAccountComplianceReviewCases`, `RevealAccountComplianceReviewNotices`, `RevealAccountComplianceReviewItem`, and `RespondToAccountComplianceReviewCase`. The `Get*` and `List*` wildcards match none of them, and this holds for `Allow` statements and `Deny` statements equally.